**Single-customer test refresh**

A single-customer test refresh limits the damage from a possible fault at `auth.claude.com` in Linked billing (Claude Platform OAuth, beta). Use it when a lost network connection, a `5xx` or a timeout has made you stop refreshing one customer. Pause refreshes for all the others, then refresh just one of them and act on the result:

- New tokens: resume the rest.
- `invalid_grant`: try another customer.
- Anything else: keep the rest paused, and handle that failure by its usual rule.